**Which Agent SDK option lets an MCP tool through, and which one blocks it?**

The Claude Agent SDK has one permission option for each direction. `allowedTools` pre-approves MCP (Model Context Protocol) tools, and `disallowedTools` denies them.

Entries in `allowedTools` can name one tool or a whole server. For a server configured under the name `postgres`, this TypeScript option pre-approves only its `execute_sql` tool:

```typescript
allowedTools: ["mcp__postgres__execute_sql"]
```

A wildcard such as `mcp__claude-code-docs__*` permits every tool from the `claude-code-docs` server instead. When the goal is the opposite, keeping the agent from running a particular MCP tool, `disallowedTools` is the option that denies it.